**What `fallback-credit-2026-07-01` unlocks for the token's format**

`fallback-credit-2026-07-01`, the beta header for fallback credit on Claude Platform, is a requirement for sending the credit token as an object. That token comes from a refused request and is redeemed by a retry on another model. It can travel as a string or as an object, and an object on a request that lacks the beta is rejected with a 400 `invalid_request_error`:

```text
fallback_credit_token: Input should be a valid string
```

Either of two edits clears the error. Add the beta to the retry, or send the token in its string form.